The Supabase connector for Claude supports several development tasks that a user directs through natural language commands. Its marketplace listing names four of them: accessing real-time logs for debugging, generating TypeScript types for the user's schema, creating and applying database migrations, and managing development branches.